**Incident review: `previous_message_not_found` on the second turn of every chat**

*What happened.* A support chatbot built on the Claude Messages API used cache diagnostics, a feature in which a request's `diagnostics` object points `previous_message_id` at an earlier turn. After September 9, 2026, the second turn of each conversation reported `previous_message_not_found`, although no request was rejected.

*Cause.* The bot's first turn sent only the `cache-diagnosis-2026-04-07` beta header. On September 9 the API began storing a request's fingerprint only when the request includes the `diagnostics` object. Header-only requests were still accepted, but they left no fingerprint for the next turn to find.

*Fix.* The bot now includes `diagnostics` on every turn. The first turn has no predecessor, so it sends:

```json
"diagnostics": {"previous_message_id": null}
```

*A second bug found along the way.* The team's logger treated the presence of a `diagnostics` key in a response as proof that diagnostics had been requested. That test stopped being reliable on September 18, 2026, when responses to requests carrying the beta header started to include the field every time, with `null` for requests that had no `diagnostics` object. Before that date the field was left out in that case. The logger now checks for a non-null value.

*Follow-up.* Cache diagnostics left beta on the Claude API on September 23, 2026. The header was no longer required, and requests that kept sending it behaved as before, so the team removed it at the next convenient release. From the same date all `POST /v1/messages` responses included `diagnostics`, with or without the header, which makes the non-null check necessary for every Messages call the logger sees.